Once a self-hosted Claude Managed Agents server has an encryption key, it can't use secrets that were never encrypted. This shapes how you repair a Docker Compose rollback whose log says `no encryption key is configured`. Handing the old release the key you added during the upgrade is only the first part: after copying it from the new `.env` to the old one, stop the old stack with `docker compose down` in its directory, let the new release encrypt the remaining secrets, and then redeploy the old release. The line to copy is `CMA_STORE__CREDENTIALS_ENCRYPTION_KEY`.